Scan Configuration is the NightVision plugin skill that helps set up DAST (Dynamic Application Security Testing) scans. It creates targets, configures authentication, manages projects, records HTTP traffic for complex workflows and defines scope exclusions. Authentication can be configured with Playwright, headers or cookies. The NightVision plugin is listed in the Claude plugin marketplace, and this skill can be called directly with `/scan-configuration`.